Suppose you have no commerce agent yet and want a customer-facing shopping agent, a merchant agent for store operators, or the pair, built on the Claude for commerce reference packages. The blueprint's Claude Code plugin has a command for that starting point. It asks questions about your stack and repeats the resulting plan to you before generating the scaffold. Run it in Claude Code as:

```
/scaffold-commerce-agent
```